**Q: I'm writing a parser for the Create Workspace response. Which fields come back, and which can be null?**

The Claude API's `POST /v1/organizations/workspaces` endpoint returns a Workspace object with these fields:

- `type`: always `"workspace"`
- `id` and `name`: strings
- `created_at`: an RFC 3339 datetime string
- `archived_at`: an RFC 3339 datetime string, or `null` if the Workspace is not archived
- `compartment_id`: the identifier of the encryption compartment
- `data_residency`: `allowed_inference_geos`, `default_inference_geo` and `workspace_geo`
- `display_color`: a hex color code
- `external_key_id`: a string or `null`
- `tags`: string key-value pairs
- `user_profile_id`: a string, or `null` if no user profile is attached

The nullable fields are `archived_at`, `external_key_id` and `user_profile_id`.